**Setup script caching in cloud environments**

A setup script is part of a Claude Code cloud environment, the saved configuration that controls network access, environment variables, and setup scripts for cloud sessions. Caching of the setup script is conditional on its running time: the script is cached only when it finishes in roughly five minutes. A script that takes longer than that is not cached. The five-minute figure is approximate and should not be treated as an exact cutoff.